An architect at a logistics company keeps hitting the same missing capability when running Model Context Protocol (MCP) servers in production. She has drafted new specification text and wants a group of enterprise practitioners to adopt it as their own proposal.

The MCP Enterprise Interest Group (Enterprise IG) can take up the problem behind her draft, but it will not take ownership of the draft itself. Writing or owning SEPs, the proposals for changing the MCP specification, is outside its scope. It produces three kinds of output: problem statements, use cases and recommendations. Concrete specification changes are driven through the appropriate Working Groups.

Her useful move is to describe the gap as a problem statement or use case and contribute it to the Enterprise IG through GitHub Discussions or a Discord thread, leaving the specification wording to the relevant Working Group.